**Q: What does my backend use to reach Claude on AWS Bedrock?**

It uses the Bedrock client. In a typical chat application, the Bedrock client runs on your application's server and sends the request to AWS Bedrock (Amazon Bedrock), where the chosen Claude model generates a response. Your server first receives the user's text from the web interface, then uses the Bedrock client to make the call. The request that the client sends carries the user message along with a model ID, which names the model that should handle it, such as Claude Haiku or Claude Sonnet.